Claude Cowork can convert the Excel workbook from a market sizing task into a sensitivity model, meaning an interactive spreadsheet in which the user adjusts key assumptions and sees how the market size changes. A follow-up prompt in the conversation requests it:

```
Turn the Excel into a sensitivity model. Let me adjust the growth rate, market penetration, and competitive capture assumptions to see different scenarios.
```